**The GovTribe Plugin for Claude: An Overview**

GovTribe is a plugin listed in the Claude marketplace on claude.com. Its listing describes it as offering "Government contracting research, capture, pricing, and proposal workflows using the GovTribe MCP server." The plugin divides this work among five skills, each with a description of the tasks it is meant to handle:

- govtribe-capture-workflows
- govtribe-deep-dive
- govtribe-market-intelligence
- govtribe-pricing-data
- govtribe-proposal-workflows

Two of the five have names ending in "workflows," and they address different questions about a government contract: whether to pursue it, and how to respond to the solicitation.

The first, govtribe-capture-workflows, assesses government contracting opportunities and pursuit decisions. Its listed uses include bid/no-bid recommendations, meaning advice on whether or not to submit a bid. It also covers eligibility and vehicle-access gates, opportunity fit, pipelines, incumbents and competitors.

The second, govtribe-proposal-workflows, starts from documents that the government issues, namely solicitations and their amendments. From these it produces compliance checklists, requirement matrices, annotated outlines, proposal workbooks and draft responses. GovTribe's description directs this skill at proposal compliance work.

The practical difference lies in the output. A request to govtribe-capture-workflows ends in an assessment, such as a judgment on fit or a recommendation to bid or decline. A request to govtribe-proposal-workflows ends in working material for the proposal itself, such as a matrix of requirements or a drafted response.